**Annotated terminal session: a forgotten line in a shell profile**

Months ago, a developer opened the **API keys** page in the Claude Console, created a key, and exported it from a shell profile as `ANTHROPIC_API_KEY`. The Console labels it an "API key"; its full name on Claude Platform is Developer API key. It is a secret that its owner creates and that goes out with each request to the Claude API.

Today the developer wants to work with a short-lived access token and signs in with the `ant` CLI:

```bash
ant auth login
```

The browser sign-in completes and the CLI stores a token, yet nothing uses it. The old variable is still set, and while it is set both the CLI and the Claude SDK take the key and skip the search for a CLI sign-in. Workload Identity Federation, the short-lived-token method for CI, servers, and clusters, would be skipped for the same reason.

The developer deletes the export line from the profile, then clears the open shell and checks the result:

```bash
unset ANTHROPIC_API_KEY
ant auth status
```

The first command affects only this shell. The variable has to be unset everywhere the code runs, so any other place that defines it needs the same cleanup. The second command shows which credential the CLI uses now.

One more place is worth reading: the script itself. A credential that code passes to the SDK comes ahead of `ANTHROPIC_API_KEY`, so a key handed to the client in code would still be used after the variable is gone. An SDK client created with no arguments (in Java, with `fromEnv()`) finds the stored CLI token without help.